Creating a room, inviting to a room, joining a room and listing rooms are the actions named by `memory_create_room`, `memory_invite_to_room`, `memory_join_room` and `memory_list_rooms`. Deletion is named by two other tools, `memory_delete` and `memory_delete_domain`. These six account for half of the 12 tools in a Claude marketplace plugin that Mnemoverse describes as hosted persistent memory for AI agents, and the plugin is called MCP Memory.